**Q: A colleague mentioned a five-point checklist for picking tasks to hand to Claude Cowork. My task only meets three points, so I guess it doesn't qualify?**

A: It can still qualify. The checklist comes from Austin Lau, Anthropic's growth marketing lead, who wrote that you don't need all five criteria, but a good candidate hits a few. His five ingredients of a Claude Cowork-shaped task are:

1. More than one thing goes in.
2. A file comes out.
3. You'll do it again.
4. You already know what good looks like.
5. The middle is the boring part.

Lau suggested the list in his June 3, 2026 article for people who are getting started and unsure which projects to delegate.